An additional install of a Claude Enterprise MCP tunnel is a second or later deployment of the tunnel stack for a tunnel that already exists. Its Helm `values.yaml` repeats the tunnel ID, the tunnel domain, and the routes without change. It also needs a `gateway.replicaCount` (default 2) that holds all installs to three tunnel clients at most. If the existing install is staying, create the new file in a new directory so that the existing install keeps its files.